A finished Claude Design project can go to a tool you already use. The destinations are Wix, Vercel, v0, Replit, Netlify, Miro, Lovable, Hyperframes, HubSpot, Gamma, Canva, Base44, and three Adobe products: Adobe Experience Manager, Adobe for Creativity, and Adobe Journey Optimizer. The design can also become a PDF, a PPTX file, Google Slides, standalone HTML, or a .zip download. All of these options are behind one control, the "Export" button at the upper right of the project view.